# Worked example: where each openshell-policy command runs on a Mac

A developer on a Mac has the NVIDIA OpenShell gateway running in Docker for the openshell-policy quickstart (in Anthropic's claude-quickstarts repository) and wants to reach the demo. The Mac cannot reach Docker Desktop's Linux VM network, so the OpenShell CLI, the prover, `ant` and agentpolicy live in an ops container next to the gateway, and `scripts/ops <command>` executes a command there with the repository mounted at its own path.

The full run sequence is:

```sh
scripts/ops make test
scripts/ops make keys && scripts/ops make check
make apply && make image
scripts/ops make openshell-settings
scripts/ops make enforce-check
scripts/ops make dispatcher                 # and, in their own terminals:
OPS_ANT_PROFILE=1 scripts/ops make reviewer
scripts/ops make audit
OPS_ANT_PROFILE=1 scripts/ops make demo
```

Two questions explain the shape of every line.

**Does the target run in the container?** Most do, which is why they carry the `scripts/ops` prefix. The third line has none, because `make apply` and `make image` run on the machine itself. So do `make dev`, `make pki` and `make gateway-up`, which the developer ran during setup.

**Does the command call the API with the developer's own credentials?** The reviewer and the demo do, so they need the `ant auth login` profile inside the container. `OPS_ANT_PROFILE=1` mounts that profile read-only. The dispatcher, which polls the self-hosted environment for work, runs on the environment key alone, and the variable must never be set for it. The `make audit` line in the sequence also goes without it.

The dispatcher occupies one terminal, and the reviewer, audit and demo commands each get their own.